A gardening Q&A site gets a complaint that one answer reads differently from the rest. The developer suspects that the main Claude model declined the question and a backup model wrote the reply. His plan is to guess the author from the writing style.

No guessing is needed, because the response itself holds the evidence. The site uses client-side fallback, the beta middleware in the Claude Platform SDKs that retries a refused request on the fallback models that a developer lists. To see which models ran, he reads two parts of the response: the `model` field and the `fallback` blocks. Together they show the models involved in that request.

He adds a line to the site's logging that saves `model` and any `fallback` blocks next to each published answer. The next time a reader asks about an odd reply, he can look up which models ran.